**Questions about surprises in Claude Code's prompt input**

*My misspelled words were underlined earlier, and now they aren't. Why?*

Claude Code's spell checking, which is off by default and turned on with the `spellcheck` setting, runs aspell, hunspell or ispell as a separate program. If that checker fails, Claude Code restarts it once. A second consecutive failure, whether at startup or later in the session, ends checking until you restart Claude Code.

*Can a slow checker cause the same thing?*

Yes. Any answer that takes longer than 15 seconds leaves the words Claude Code was waiting on unmarked. The third such delay stops checking, again until a restart.

*What if nothing was ever underlined?*

Besides repeated failures and repeated slow answers, the remaining reason Claude Code can't keep a checker running is absence: none is installed, or the one you named in `checker` is missing.

*I pressed Enter and my prompt came back. What happened?*

Claude Code found invisible Unicode characters, such as zero-width spaces, tag characters or bidirectional controls, and removed them before sending. It does this so that copied text can't smuggle in instructions your terminal doesn't draw, and it cleans collapsed pasted-text references too. With `Removed 3 invisible characters · review your prompt · enter to send`, nothing left your input box; read it and press Enter. With `Removed 3 invisible characters from your prompt`, an empty box means it was sent, and remaining text means press Enter again.

*Will the cleanup damage Persian text or emoji?*

Claude Code keeps the joiners that Persian and Indic scripts use and the selectors within emoji sequences.